Part 1 of the regulatory-legal plugin's cold-start interview, in Anthropic's claude-for-legal repository, is the watchlist, the list of regulators to monitor. It is allotted 2-3 minutes. The watchlist feeds `/regulatory-legal:reg-feed-watcher` and the `reg-change-monitor` agent, and the feed pulls only from regulators named on it. Anything left off is invisible to the plugin until the user pastes it in through `/regulatory-legal:policy-diff`.